A feedback officer at an aid agency reads reports from community members and wonders how a peer organization protects those people when it uses AI.

Nayid Orozco, who runs Prosper Global's Claude deployment, described two protections in Anthropic's "Claude for Nonprofits" Q&A. The first concerns data. Prosper Global screens and redacts direct identifiers and the most sensitive content before anything goes into Claude. Orozco said inputs and outputs are retained for a default period for abuse detection and are then deleted, and that under Prosper Global's Enterprise commercial terms, customer data is never used to train the models. The organization documented all of this in a formal privacy impact assessment.

The second concerns oversight: "we kept a human in every loop that mattered." The officer should read the training point as Orozco's statement about Prosper Global's Enterprise commercial terms.